**MCP App typography scale**

The typography scale for MCP Apps, the interactive interfaces that appear within Claude's conversational flow, has three size levels: heading, body and caption. It pairs those sizes with two weights, regular and emphasized. Claude's design guidelines ask developers to stick to this set rather than add further sizes or weights. The reason given is that a small scale creates clear hierarchy without visual noise.